Writing an on-call runbook for a car-sharing service, an engineer reaches the step "turn the credential back on" and realizes that the place to do so depends on the kind of key.

When the Compliance API returns a 401 with `API key has been deactivated.` and the key was only disabled, there are three locations:

- A Compliance Access Key (`sk-ant-api01-...`) is re-enabled in claude.ai on the API settings page, `claude.ai/admin-settings/api-access`, found as **API** under **Organization settings**.
- A Console Admin API key (`sk-ant-admin01-...`) is re-enabled in the Claude Console on the Admin keys page, `platform.claude.com/keys/admin-keys`.
- If the parent organization is enrolled in Centralized Management, a parent organization owner re-enables a key that works across all organizations, using the API keys page at `admin.claude.com/api-keys`.

None of these pages brings back a deleted key, which has to be replaced with a new one.